Before a funding pitch, a startup founder looks at his slides and sees three shades of blue, headings in one font on some slides and another on the rest, and nothing that holds the deck together. He wonders what a ready-made look would actually give him.

Anthropic's theme-factory skill, in the anthropics/skills repository on GitHub, answers that. Its stated purpose is to apply consistent, professional styling to presentation slide decks. Every theme it offers has three parts: a cohesive color palette given as hex codes, complementary font pairings for headers and body text, and a distinct visual identity suited to different contexts and audiences. Choosing one theme therefore settles his colors, his heading font and his body font together, and the theme's visual identity can match the audience he is presenting to.